A staff scientist knows her goal is to let colleagues run experiments they cannot run today, and she must now make the case in a proposal. Phase 3 of the Optimization Function Selection skill in Anthropic's bio-research plugin turns such a goal into an explicit argument.

It first maps goals to frameworks: A (fundamental knowledge) to Basic Science, B (enable experiments) to Technology Development, and C (solve a practical problem) to Invention. Her goal is B.

Four steps follow. She states the framework: "This project should be evaluated as [basic science/technology development/invention]." She defines the specific metric that the X-axis and the Y-axis each measure. She scores each axis Low, Medium or High and gives her reasoning. Last comes the threshold check: the project should score at least medium-high on one axis, and if both are low-medium, the skill says, "you have a problem."